None of the existing identity rules at a laundromat payments startup was made for private connections to MCP servers, and its admin expects to leave the creation dialog to build one elsewhere.

There is no need to leave. When creating an MCP tunnel in the Claude Console (research preview on Claude Platform), turning on **Set up programmatic access** reveals a **Federation rule** picker. The rule must have the `workspace:manage_tunnels` scope. The admin selects an existing rule with that scope or clicks **Create federation rule** to make one inline.

Deployment later calls for the rule's ID, which begins with `fdrl_`. The rule is an org-level object and is not stored on the tunnel, so the ID is found on the **Rules** tab of the Workload identity page, `platform.claude.com/keys/workload-identity?tab=rules`.